Keeping state between requests does not fit an arrangement built on not storing prompts and responses after the API response is returned. That arrangement is legacy zero data retention (Legacy ZDR), and a resource whose session transcripts persist until the customer deletes them falls outside it. On Claude Platform this describes Claude Managed Agents. The self-hosted form of Claude Managed Agents is excepted, since customers hold the transcripts themselves.